Prompt caching in a Claude API loop is diagnosed by reading the loop's code for two things. The first is whether a cache breakpoint is set at all. The second is whether any code edits, trims or reorders earlier messages, `system` or `tools` between one call and the next. `/claude-api latency-optimize` makes both checks when a developer reports that caching isn't working, then states the finding: either that nothing alters those parts, or where in the code the alteration happens.